**My script expects an empty reply after it archives an agent on Bedrock. Is that what comes back?**

No, the reply has a body. The beta Archive Agent endpoint on Amazon Bedrock, `POST /anthropic/v1/agents/{agent_id}/archive`, answers with HTTP status 200 and a `BetaManagedAgentsBedrockAgent` object. That type represents a Claude Managed Agents `agent` on Amazon Bedrock, so your script receives JSON describing the agent. In Anthropic's sample response, the object has `"type": "agent"` along with fields such as `id`, `name`, `model`, `tools` and `archived_at`. Update the script to treat 200 with an agent object as the successful result.